Lucía arrived at ten, opened her laptop and found no draft in the incident folder. She had set Claude Cowork to write outage reviews at 9am every weekday, but the laptop had been asleep in her bag during the commute.

Her setup is a scheduled task, a job that Claude runs at set times, and it writes to a folder stored on her own machine. For a Claude Cowork scheduled task to use a folder on a computer, that computer has to be on and awake, and the Claude desktop app has to be open, so that Claude can access the folder. Lucía's sleeping laptop didn't meet those conditions. To get the 9am draft, she needs the machine powered on, awake and running the Claude desktop app when the task runs.